Fiona Fung, Director of Engineering for Claude Code and Claude Cowork, spoke at Code w/ Claude SF 2026 about how her team works. She walked through how the Claude Code team's processes and structure changed once agentic coding became the default way of working. Her account appears under the title "Running an AI-native engineering org" and covers the norms the team rewrote, how it rolled them out, and how to tell whether they are sticking.